User approval is the condition for saving brand voice guidelines in Tribe AI's Brand Voice plugin for Claude Cowork. According to the orientation message of the discover-brand skill, nothing gets written before the Save stage. After the user has approved the guidelines, they go into the working folder at this path:

```
.claude/brand-voice-guidelines.md
```